The Opsera DevSecOps plugin, listed in the Claude plugin marketplace, accepts natural-language requests in addition to slash commands such as `/architecture-analyze` and `/compliance-audit`. Its listing suggests two requests to try. One is "analyze the architecture of this project for risks" and the other is "audit this repo for HIPAA compliance."